REFERENCE.md in the applying-brand-guidelines skill, a custom skill in Anthropic's claude-cookbooks repository, lists minimum font sizes among its sample accessibility standards for the fictional Acme Corporation. Body text must be at least 11pt in print or 14px in digital documents. Caption text may be smaller, but no less than 9pt in print or 12px in digital documents.